**Q: Our internal MCP connector would look nicer in Claude Desktop with our team logo. Can I just point the config at an image URL?**

An image URL won't work. Claude Desktop v3.1623.0 (2026-10-20) added an `icon` value to remote and local entries in `managedMcpServers`, the managed configuration key that lists MCP servers, but the value had to embed the image itself. It accepted a PNG or JPEG written as a base64 `data:` URI of at most 4,096 characters.

Any other non-blank value, such as a plain URL, another image format or a URI over the limit, was ignored with a configuration warning. For fleets on mixed versions, releases earlier than v3.1623.0 ignored `icon` and kept the entry, so adding a logo did not remove the server on those devices.